Arguments ending in `_wo` are write-only arguments in the Anthropic Terraform provider (beta), and secrets go in them. Their values come from variables declared with `ephemeral = true`. The matching `_wo_version` argument must be set too, and changing it sends a new secret value. Write-only secrets need Terraform 1.11 or later. The variable declaration looks like this in HCL:

```hcl
variable "secret" {
  type      = string
  ephemeral = true
}
```